The Code with Claude session on BioKEA, titled "Claude can code, experts still matter: building BioKEA's biodiversity stack," covers the patterns that worked when a scientist-founder built a biodiversity discovery stack with Claude as primary coding partner. It also makes an argument about where leverage lies: when generation is cheap, taste and domain judgment "become the real leverage," in the words of the session description.